`OTEL_LOGS_EXPORTER`, the variable for server log export, has three accepted values in self-hosted Claude Managed Agents 0.20.0: `otlp`, `console`, and `none`. With any other value, the server doesn't start. Release 0.18.0 ignores the variable, so an unsupported value can sit unnoticed until the upgrade. Before moving to 0.20.0, either unset the variable, which is the advice unless you want the server log exported, or confirm that it holds one of the three values.